**Q: My monitoring reads `mount_as` from the Bedrock Managed Agents session to check whether the S3 folder is writable at this moment. That's reliable, right?**

That field does not tell you the live state. In a Managed Agents session response on Amazon Bedrock (beta), an `s3_mount` resource is an S3 folder mounted into the sandbox, and its `mount_as` value is either `"read_write"` or `"read_only"`. The value is the mode the folder is mounted in each time the sandbox starts, as set when the session was created. It does not report the folder's current mode. A session created with `"mount_as": "read_write"` returns that setting as configuration, so a check that treats it as the folder's present status is reading the wrong thing.